**I'm a quant-leaning researcher. I believe the Remesh connector for Claude has tools for things like crosstabs and correlations as well as open-ended text. Have I got that right?**

You have. The Remesh connector's tool list in the Claude marketplace includes `get_correlation_matrix`, `get_crosstab_participant_stats` and `get_quantitative_stats` for numerical work. Its other analysis tools are `get_analysis_result`, `get_relevant_insights` and `get_relevant_responses_and_poll_results`. The mix matches the platform itself: Remesh runs structured conversations with hundreds of real participants at once and combines open-ended responses with polls, rankings and audience segmentation. The listing says that the connector lets you explore results across topics, sentiment, poll statistics and audience segments, and pull verbatim responses and findings into summaries, briefs and reports.